Windsor.ai, a plugin in the Claude marketplace, can manage Google Business Profile by publishing posts, replying to reviews and updating hours and listing details. Its listing also says it can make changes to Klaviyo flows, Salesforce records, GoHighLevel contacts and invoices, and Amazon Seller Central listings. As with its other actions, Claude asks the user to confirm each change before it runs.